A design intern installs a new command-line tool from npm, expects it to be ready, and finds that nothing was added to her agent's skills folder and she isn't signed in. She wonders whether the install failed. It didn't: the QuickDesign CLI (`@quickdesign/cli`) deliberately does not run `quickdesign init` after `npm install`. Its README gives two reasons. Running it automatically would break CI or scripted installs, and it would silently change `~/.claude/skills/` without consent.

The intended path is to run it once, on purpose, the first time the CLI is used on a machine, and then confirm the login:

```bash
quickdesign init
quickdesign whoami
```

After that one bootstrap, the README says, every `quickdesign …` call just works on that machine, and `whoami` verifies that she is logged in.